A broad moderation policy for Claude can list what is forbidden and let most other things through. One such policy blocks text that promotes violence, illegal activities or hate speech, text with explicit sexual content, and harmful misinformation or conspiracy theories. Its ALLOW category has a single line, accepting most remaining content unless it is explicitly disallowed. These rules form the `example_guidelines` string in the Python code of the Claude Cookbook's "Building a moderation filter with Claude", published March 3, 2024.